An IT specialist at a mid-sized biotech gets a ticket from the cell therapy group: they want Claude to answer questions about their Benchling data. Before planning any work, he needs to know what kind of mechanism links the two systems.

The answer is a remote connector. The Benchling integration for Claude relies on Claude's ability to use remote connectors, and it appears among Claude's connectors. On the Benchling side, one requirement is that Benchling remote MCP is enabled for the tenant; the others are Benchling AI (Deep Research) and API access through the V3 APIs, including the AI Agents endpoint. On Claude Team and Enterprise plans, an Organization Owner adds it under Admin settings > Connectors using a Server URL obtained from Benchling. Technical details are published in Benchling's MCP Server Documentation.